**Q: I've spent years on protocol design, and some corners of MCP strike me as inconsistent. Is that sloppiness, or is it tolerated on purpose?**

Some inconsistency is knowingly accepted. The Model Context Protocol (MCP) follows a design principle called "pragmatism over purity," under which it makes practical tradeoffs in service of adoption and usability and doesn't pursue theoretical elegance at the cost of real-world utility.

When a "correct" design creates friction for implementers, MCP considers whether a "good enough" design would serve the ecosystem better. The acknowledged price is some inconsistency, some historical accidents, and some decisions that might be made differently with hindsight.